Claude Code self-hosted environments, which run sessions on an organization's own infrastructure, are available in public beta to organizations on Claude Team and Enterprise plans, according to Anthropic's announcement of August 6, 2026. Two conditions apply. The feature is off by default, and it is not available for organizations using ZDR.